Tool result events are among the records that Cowork exports through OpenTelemetry (OTel), and they are the data to analyze for tool usage patterns. Across an organization, they show which tools are used most frequently, how often tools succeed, how long they take on average, and what error patterns appear. Cowork monitoring is available on Team and Enterprise plans. For sessions that run on a user's computer, OTel monitoring needs Claude desktop app version 1.1.4173 or later.